Claude Tag is used inside Slack, where it finds answers in connected docs and replies in the thread where it was asked. Its answer-finding uses cover several kinds of question: looking up a policy, checking a runbook, recalling a prior decision, and answering from the Slack channel alone. Searching a docs source such as Google Drive, Notion or Confluence requires that the channel has a connection to it, while answers taken only from channel history need none.